If you want a test agent that runs the built-in tools without stopping to ask for your approval, the self-hosted Claude Managed Agents quickstart builds one on `claude-opus-5-6`. The whole definition fits in a short Markdown document with frontmatter:

```markdown
---
name: Quickstart agent
model: claude-opus-5-6
tools:
  - type: agent_toolset_20260401
---

You are a helpful assistant.
```

Store it as `quickstart-agent.md`. Once `ANTHROPIC_BASE_URL` and `ANTHROPIC_API_KEY` direct the `ant` CLI to your own server, the command that turns the document into an agent is `ant apply --yes quickstart-agent.md`.